# How to add a prompt to an MCP server and run it in Claude Code

A prompt is a saved message that an MCP server offers to its users. These steps use the MCP Python SDK and a server that was named `rooms` when it was connected to Claude Code.

**1. Write the function.** Copy the message into a function that returns it, replace each changing part with a parameter, and place `@mcp.prompt()` directly above the definition. Here only the date varies, so the single parameter is `day`:

```python
@mcp.prompt()
def book_team_meeting(day: str) -> str:
    """Book the team meeting. Give the day as a date like 2027-03-01."""
    return (
        f"Find an available room for eight people at 9:00 a.m. on {day}. "
        "If no room is available at 9:00, try 10:00, then 11:00. "
        "Book the first room you find, "
        "and tell me which room and time you booked."
    )
```

**2. Start a new Claude Code session.** Do this after adding a prompt to the server.

**3. Type `/` and find the entry.** The list of commands shows the prompt as `/rooms:book_team_meeting (MCP)`. The word before the colon is the name given to the server at connection time, and the part after it is the prompt's name.

**4. Pick it with the Tab key.** Tab fills in the prompt's full name, which looks different from the list entry.

**5. Type the argument and press Enter.** An argument is the input that you supply for a parameter, in this case the date:

```plaintext
/mcp__rooms__book_team_meeting 2027-03-01
```

Claude receives the whole booking message with `2027-03-01` where `{day}` stood.